Describing a custom tool's inputs for Claude in the Python Agent SDK usually takes one short dict, such as `{"text": str, "count": int, "enabled": bool}`. This simple type mapping is the recommended choice. When validation is more complex, write JSON Schema instead. A class-based option exists too, in the form of a TypedDict. Whichever of the three is chosen, it goes in the `input_schema` argument of the `tool()` decorator, which defines MCP tools.